Users of Malik's real-estate research app stare at a spinner while several agents gather zoning information. He wants a progress panel showing when a helper starts, what it was asked and when it answers, and he assumes that means watching each helper separately.

One stream covers it. In a Managed Agents multiagent session (beta `managed-agents-2026-04-01`), the session-level event stream is the orchestrator's primary thread, a condensed view of the whole run. The orchestrator is the agent that plans and delegates, and each worker researches in its own session thread. Workers appear on the primary thread as delegation traffic:

- `session.thread_created` fires when a worker is spawned.
- `agent.thread_message_sent` fires when the orchestrator hands a worker a sub-question.
- `agent.thread_message_received` fires when the findings come back.

Malik opens the stream in the Python SDK with `client.beta.sessions.events.stream(session.id, betas=["managed-agents-2026-04-01"])` and maps those three event types to rows in his panel.